# Code review: empty, null and absent values in Compliance API activities

This Python function summarizes activities parsed from the JSON that Claude Platform's Compliance API returns at `GET /v1/compliance/activities`.

```python
def summarize(a):
    if a.get("type") == "platform_workspace_updated":
        for u in a["updates"]:
            if u["type"].startswith("max_"):
                print(u["type"], u["current_value"] or "0")
            elif u["type"] == "tag_count":
                print("new tags:", u["current_value"].split(","))
    elif a.get("type") == "plugin_installation_preference_updated":
        print(a["previous_installation_preference"], "->",
              a["installation_preference"].upper())
```

**`a["updates"]` can fail.** The array is optional on `platform_workspace_updated`, the record of a workspace edit. Use `a.get("updates", [])`.

**`or "0"` inverts the meaning.** `max_api_key_age_hours`, `max_api_keys`, `max_members` and `max_oauth_apps` are limits. When one has an empty value, the workspace has no limit of that kind. Print "no limit" rather than zero.

**There are no tags to split.** A `tag_count` entry reports how many tags the workspace had before and after, each as a decimal string. Keys and values of tags are never recorded. Use `int(u["current_value"])`.

**The previous preference may be missing.** `plugin_installation_preference_updated` records an org admin changing a plugin's installation preference. `previous_installation_preference` is the earlier value at the same level, organization or group, and it is absent when nothing had been set there. Indexing then raises `KeyError`, so read it with `.get()`.

**`.upper()` breaks on deletions.** `installation_preference` is set only when the `action` is an update. For delete actions, such as `deleted` when an override is cleared, it is null. Check `action` first and report the cleared override instead of a new value.